An owner whose business runs in pounds should see `GBP 1,240` on a page, and one who works in Australian dollars should see `AUD 18,400`. To get this right, skills in Anthropic's small-business plugin take the ISO currency code from the `## Business context` block, as `shared/currency-and-locale.md` directs, and attach it to each figure. Sample `USD` amounts are illustrations of format, never a fallback. The requirement is set in the plugin's `artifact-style.md` guide.